A poller that always resumes from its last cursor, or keeps raising `created_at.gte`, can permanently miss Security posture activities. The cause is late arrival: an activity may turn up in query results only after the poller has moved past its `created_at` timestamp. This happens because any of these activities can exceed the usual 1-minute indexing lag of the Compliance API Activity Feed.